An upstream on Amazon Bedrock or Google Cloud's Agent Platform may reject beta fields in the requests that an LLM gateway forwards from Claude Code. The remedy is on the client side: Claude Code can leave pre-release capability headers and body fields out of its requests. For a gateway with that kind of upstream, distribute `CLAUDE_CODE_DISABLE_EXPERIMENTAL_BETAS` to developer machines.